Strangers can post to the URL where a veterinary clinic's Rust scheduling service hears about its Claude agent's activity. The developer's stopgap is a hard-to-guess path, which says nothing about who sent a request or when.

Managed Agents webhooks, the HTTP deliveries that Claude Platform sends to your server, come with a signature and a timestamp. The Rust SDK checks both in one call:

```rust
let event = client.beta().webhooks().verify(&body, &headers)?;
```

The two inputs are the raw request body and the request headers. When both checks pass, the call returns the parsed event, and the `?` passes any failure up to the handler. The method is beta and sits under `client.beta()`. Among the cloud platform clients, only `platforms::aws` and `platforms::google_cloud` have the Managed Agents methods.